Developers looking for an iMessage-style web chat to use with Claude Code, one that runs locally on localhost, can find such a tool in the Claude plugin marketplace on claude.com. The plugin that supplies this local chat interface is called Fakechat, and its entry sits at claude.com/marketplace/plugins/fakechat.